**When the Daytona webhook logs `REFUSED`**

A `REFUSED` line in the log of the claude-quickstarts Daytona webhook app means that a work item arrived without a per-session secret and was force-stopped. This happens because some self-hosted environments do not issue those secrets. An override exists that places the environment key in the sandbox, lets these items run and brings skill downloads back. According to the README, it is appropriate only if all sessions in the environment trust one another. The override is `ALLOW_ENVIRONMENT_KEY_IN_SANDBOX=true`, exported on the host.